Lena is triaging two misbehaving tests and must decide who gets each one. One passes on laptops and fails in the pipeline. The other fails intermittently.

The example correlation table in the test-failures reference of Anthropic's On-Call Kit, which is fictional content, has a row for each. A test that is green locally, red in CI, and reads wall-clock time or the network usually has a hermeticity bug, meaning it depends on things outside itself. It is routed to the test owner via CODEOWNERS and is not an infra incident.

The other row covers one test flaking over 10% whose history shows flakes clustered on one runner class. It points to resource contention on that class, routes to the runner-infra owner, and suggests a temporary skip with an expiry. That row is marked unverified, so Lena should treat it as a hypothesis.